A volunteer who helps newcomers with the Confluence plugin has watched one account disparage whole groups of people again and again. She asks whether the project can remove such a person for good, and what conduct would justify it.

The Code of Conduct for anthropics/claude-tag-plugins, the GitHub repository of SaaS plugins for @claude, reserves the fourth and last of its Community Impact Guidelines for this: Permanent Ban. Community leaders follow these guidelines when determining consequences. Level 4 covers demonstrating a pattern of violation of community standards, including sustained inappropriate behavior, harassment of an individual, or aggression toward or disparagement of classes of individuals. Repeated disparagement of groups fits the last of those. The consequence is a permanent ban from any sort of public interaction within the community. The volunteer may report the behavior to the leaders at opensource@anthropic.com.